**Q:** Which names are off limits? Marketing pitched "Claude Cowork Agent" for our office-assistant feature, built on Claude Managed Agents.

**A:** That pitch has to be dropped. Anthropic's branding guidelines for partners integrating Claude Managed Agents (beta) rule out four names:

- "Claude Code"
- "Claude Code Agent"
- "Claude Cowork"
- "Claude Cowork Agent"

Appending "Agent" doesn't rescue either product name, as both variants are on the list. Give marketing the allowed options instead: "Claude Agent" (preferred for dropdown menus), "Claude" within a menu already labeled "Agents", or "{YourAgentName} Powered by Claude" if the assistant has an existing name. Your product should also not appear to be Claude Code, Claude Cowork, or any other Anthropic product.